**Q: If I pick "view full SKILL.md" on a search result in the Legal Builder Hub, I get the entire file rather than a summary, correct?**

Correct. When you choose "view full SKILL.md" in the registry-browser skill of the Legal Builder Hub plugin, from Anthropic's anthropics/claude-for-legal repository, the skill tells Claude to fetch the file and show all of it. SKILL.md is the file containing a skill's instructions, and the search results display only its short description. The preview step exists so that you read the complete text before deciding whether to install. The skill states its aim in two words: "No surprises."